**Q: Five agents, five different executor models, all using the advisor tool. Is there one advisor value I can standardize on?**

Yes: `claude-fable-5-2`. In the advisor tool (beta), the advisor must be at least as capable as the executor, and every executor model accepts Claude Fable 5.2 in that role. Set it as `model` in each advisor tool definition and leave the executors as they are.

Check two things before rollout. A Claude Fable 5.2 advisor returns its advice encrypted, so any code that reads the advice text needs review against the advisor tool's result variants. Also, changing the advisor's `model` is an edit to `tools`, so make the change in new conversations.